Fraud reviews that took 30 minutes were completed in 90 seconds, and financial institutions got a 70x increase in review output, according to Anthropic's November 2025 article "Building AI agents for startups." The gains came from automating three jobs, namely verifying documents, detecting fraud and analyzing risk, with strict data privacy standards kept in place. The Claude-powered AI Risk Agents that did this work came from Inscribe.